**A null `user_profile_id` row in usage and cost results**

A row with a null `user_profile_id` can appear when Usage and Cost Analytics API results are grouped by `user_profile_id`. It holds two kinds of usage. One is usage that named no user profile. The other is usage that's metered outside requests, such as code execution container time. A Linked billing app in Claude Platform OAuth (beta) that reads usage per customer profile finds these amounts in that row.